**Saving or exporting conversation history before SSO is enforced in Claude**

Saving or exporting conversation history is the advice a Claude organization should give one group of employees: those who won't be added to the single sign-on (SSO) application, when SSO will be enforced. With "Require SSO for Claude" enabled, these employees cannot log in to their existing Free, Pro, Team, Max or Ultra accounts on the verified company domain. The accounts are not deleted, but they are inaccessible, so the save or export should happen beforehand.